A manufacturing IT specialist is checking a downtime report built in the Claude for Manufacturing style. It has a title, a paragraph of explanation and a table of minutes and costs, and she needs to know which font belongs where.

The plugin's artifact style gives each of its three fonts one job. The display font, at weight 600, is for page titles and section headers only. The body font is for everything read as prose. The mono (monospace) font is for every number that sits in a column: counts, quantities, minutes, currency, part numbers, work order numbers and dates in a table. Mono columns are paired with this CSS declaration:

```css
font-variant-numeric: tabular-nums
```

Her title takes display, the paragraph takes body, and the minutes and costs columns take mono.